**Q: One of my Claude Code plugins was synced from claude.ai. What name do I give the CLI to toggle it on and off?**

Use the plugin's name followed by `@synced`. Plugin arguments in the `claude plugin` shell commands are normally either a bare `name` or `name@marketplace`, but a plugin synced from claude.ai is addressed as `<name>@synced`. That form applies to both `claude plugin enable` and `claude plugin disable`. For a synced plugin called `formatter`:

```bash
claude plugin disable formatter@synced
claude plugin enable formatter@synced
```

One exception affects the disable side. If your organization requires the plugin as a synced plugin, `claude plugin disable` fails and saves nothing.